A long-haul truck driver is tracking a fare to his sister's graduation, along with a seat on that flight. He spends most of the day on the road and wonders how he will find out if anything changes.

He set those alerts with SlickTrip, a travel plugin for Claude, and SlickTrip sends the news itself. When the tracked price drops or the tracked seat opens, it emails or texts him. The checking runs without him, since SlickTrip keeps watching on its own after an alert is set.

Email and text message are the two ways SlickTrip's marketplace listing gives for these notices. The driver can change an alert's channel, so if he reads texts sooner than email at a rest stop, he can switch the alert to text.